Not every Claude Tag credential can be extended to more of Slack. Some are fixed to a single workspace or channel, and the way to reach a second place is a new connection to the service made there: open that place's page, click **Add** under **Claude's access**, select **Connector**, and pick the service under **Connect new**. You know you're in this case when **Assign access** on the connector's page rejects the change and shows "This credential was added for one place only".